**Adding and viewing federation rules**

To define a new federation rule in Anthropic's beta Organization API, send `POST /v1/organizations/federation_rules`, the Create Federation Rule endpoint. Listing the rules uses `GET` on the identical path (List Federation Rules), and retrieving one by ID uses `GET /v1/organizations/federation_rules/{federation_rule_id}` (Get Federation Rule). Callers authenticate each of these with an `org:admin` OAuth access token rather than an Admin API key.